**Entering the connection on claude.ai**

A logistics company's IT manager, Ngozi, already manages her Claude Desktop on 3P deployment from the Enterprise Admin Console. A colleague suggests configuring one laptop for their Claude Platform on AWS workspace and passing the exported file around.

Organizations that use the console skip the export and enter the connection in the console. On claude.ai, Ngozi switches to her deployment's organization and goes to **Organization settings > Desktop 3P > Connection**. She sets **Inference provider** to **Claude Platform on AWS**, fills in **Workspace region** and **Workspace ID**, chooses a **Credential kind**, and completes that method's fields. Unless she uses a helper script, she also adds a full model ID under **Models**. She finishes with **Save changes**.

Beforehand, devices need Claude Desktop 19.9903.0 or later. She also checks whether the console manages Claude Code outside Claude Desktop or Claude for Microsoft 365, because neither uses this connection.